# Onboarding memo: the order of work for PHI on the Claude API

To a new colleague on a HIPAA-ready integration,

Protected health information (PHI) means any individually identifiable health information. HIPAA readiness on the Claude API rests on a Business Associate Agreement (BAA), and the work goes in a fixed order: agreement, reading, then data.

**First, the agreement.** Eligible organizations can accept Anthropic's standard BAA in the Claude Console. An organization that requires a negotiated or custom BAA contacts the Anthropic sales team instead, and Anthropic executes the BAA and enables HIPAA readiness. Whichever path produced it, the signed BAA is the official source of truth for which features are covered.

**Second, the reading.** Before PHI passes through any feature, check the BAA together with three references:

- The HIPAA Implementation Guide at `trust.anthropic.com/resources` shows the covered features and gives detailed configuration and compliance requirements.
- The feature eligibility table shows whether each feature it lists is eligible for HIPAA readiness.
- The PHI handling guidelines describe features that restrict where PHI can appear. With structured outputs or tools that set `strict: true`, for instance, PHI must stay out of JSON schema definitions.

**Third, the model.** Some Claude models, called Covered Models, require 30-day data retention unless the organization qualifies for zero data retention (ZDR) with them. Claude Opus 5.6 is one. If a BAA covers PHI only under ZDR, a workspace with 30-day retention is no place for PHI. To use PHI with a model that requires 30-day retention, contact Anthropic support or the account team about a separate HIPAA-ready organization.

**Last, the data.** In that case, send no PHI until support or the account team confirms that the separate organization is ready.